**`access_token` and `expires_in` from a federation exchange**

`access_token` and `expires_in` are fields returned by `https://api.anthropic.com/v1/oauth/token` when a Workload Identity Federation exchange succeeds, meaning a workload's identity token has been accepted for Claude API access. The `access_token` value begins with `sk-ant-oat01-`. The `expires_in` value is expressed in seconds. AWS workloads get these fields with either an STS-issued token or an EKS projected token.